For an adoption report, Amadou wants to know how many staff at his public health department actually got answers from Claude last month. As tenant administrator for Claude for Government, he sees two headcounts on the **Analytics** page of the tenant admin portal (in beta) and isn't sure which one to quote.

**Active users** counts people whom Claude answered at least once in the selected range. **Members with usage** counts people with any usage at all in the range, and simply opening Claude Desktop counts as usage.

An employee who launched Claude Desktop and closed it without receiving a reply therefore appears in Members with usage but not in Active users. Since Amadou's question is about people who got a response, Active users is the figure to report.